A project in the Claude desktop app can hold a contract review setup for reuse. After adding a working folder that contains the incoming contract and the contract playbook for Claude Cowork, save it as a project. The playbook, the instructions and memory then stay attached, so none of them has to be uploaded again when the next contract comes in for review.